**What `model_binding_mismatch` and `organization_binding_mismatch` ask of you**

`model_binding_mismatch` says that the Claude model serving this request can't read thinking blocks from the model that produced them. The right response is to keep sending the whole conversation. `organization_binding_mismatch` says that another account produced the block, which is why the API dropped it. Both are `reason` values on `thinking_dropped` entries in `input_transformations`, which the Claude API returns under the beta header `thinking-binding-controls-2026-08-01`, and neither is yours to fix.